Tool schemas, the tool runner and the refusal of unimplemented tools all come from the Anthropic SDK, so a computer toolset driver need not provide them. The tools missing from Anthropic's sample VNC driver are `cursor_position`, `hold_key`, `middle_click`, `left_mouse_up`, `left_mouse_down`, `left_click_drag` and `zoom`. What it does cover is four clicks (`left_click`, `right_click`, `double_click`, `triple_click`), along with `mouse_move`, `scroll`, `type`, `key`, `wait` and `screenshot`. This driver is `vnc_computer.py` / `vnc-computer.ts` in the Computer Toolset Quickstart.